Email Marketing Skills - Automations.app carries a disclosure in its Claude marketplace listing about its publisher, Poptin. The listing states that the plugin's skills may suggest Poptin's free signup or mention Poptin's paid plans. It also says that a Poptin account is not needed in order to plan or draft with the skills.